"Timeline" is the seventh part of the fallback proposal structure in the proposal-builder skill of Anthropic's Small Business plugin. It states the start window, the duration and what they depend on. The skill asks Claude to say what would move the schedule, giving permit approval, equipment lead time and customer access as examples. It adds a warning: "A timeline with no dependencies listed is a promise the owner cannot keep."